**Consumer Terms of Service: the May 1, 2024 update**

Anthropic's Consumer Terms of Service cover its consumer services, such as Claude Pro. Anthropic revised these terms in 2024, and the changes took effect on May 1, 2024. The company explained the revision as part of its practice of reviewing its policies and terms so that users get the highest level of protection and clarity.